**Questions from developers starting an MCP server for Claude**

**Where can I see example server code?**
The Model Context Protocol (MCP) has a TypeScript SDK and a Python SDK, and each contains server implementation examples. They are hosted at github.com/modelcontextprotocol/typescript-sdk and github.com/modelcontextprotocol/python-sdk.

**Where is the protocol defined?**
The specification is at modelcontextprotocol.io. It covers MCP itself rather than Claude's client, which implements a subset of the specification. For sign-in design, read the authorization specification there, especially the third-party service flows.

**Can I check authentication without involving Claude?**
Yes. The MCP Inspector is a tool for validating a server's auth flows outside Claude.

**Can my server show something interactive, such as a map?**
It can, through an MCP App. An MCP App is interactive UI, for example a chart or a map, which your MCP server renders inside a Claude conversation.

**Does an MCP App need a second server, and is it required?**
Neither is the case. You build the MCP App as part of the same MCP server that exposes your tools, and a connector is free to go without one.

**How do I ship guidance on using my tools along with the server?**
Put the server in a Claude plugin. The plugin combines the server with skills that teach Claude to use it, so a person who installs the plugin gets both.